**How can I get Claude to return JSON in a shape I define?**

*I'm new to the Claude API. My code needs a JSON object with specific keys back from Claude. Is there a feature for that, or do I just describe the format in my prompt?*

There is a dedicated feature: structured outputs on Claude Platform. You send a JSON schema, which is a formal description of the fields and their types, along with your request, and Claude's response follows that schema. The shape therefore comes from the schema in the request. In the Python SDK you can express it as a Pydantic model and pass that class as `output_format` to `client.messages.parse(...)`. Pick a model that supports the feature, for example `claude-opus-5-6`.